**I'm new to Chart.js and saw `chart.update('none')` in the dashboard code Claude's build-dashboard skill uses. Am I right that it just redraws without the animation?**

That's correct. The line is the last step of `updateChart(chart, newLabels, newData)`, the function the build-dashboard skill uses to refresh an existing chart when a filter changes. The skill belongs to the data plugin in Anthropic's anthropics/knowledge-work-plugins repository on GitHub. After the function swaps in the new labels and data, it redraws the chart with this call:

```javascript
chart.update('none'); // 'none' disables animation for instant update
```

The `'none'` argument does not cancel the update. It is a Chart.js mode that turns animation off, so the chart shows the new values instantly when someone changes a filter.